**I added a GitHub repo to my Claude project last week, and my team has pushed a bunch of changes since then. Do I need to pick all the files over again?**

No reselecting is needed. Click "Sync now" in the project, and Claude's GitHub integration fetches the newest changes from the repository. Every file and folder you chose earlier gets updated in that one step. It's worth syncing periodically, and especially before you begin a new analysis or after significant changes to the repo, so that Claude works from current code. Changing which files and folders Claude analyzes is a different action, done with the "Configure files" icon.